Midway through provisioning workspaces for a game studio's player-support bot, a developer gets a 503 response with no error code. He starts rereading his bucket permissions, looking for a mistake.

For customer-owned storage on Google Cloud Storage in Enterprise Frontier Safeguards (in beta), two Admin API requests can return this error. One is the activate request, which asks Anthropic to check an External Storage (Anthropic's record of your bucket). The other is the attach request, which puts the bucket to use in a workspace. From either one, a 503 error with no `error.details.error_code` means that Anthropic couldn't run its check.

Send the same request again in a few minutes. If the 503 continues, contact your Anthropic account team. An activate check that ran and failed is reported differently, as a 400 error with the code `storage_verification_failed`.